# Cheat sheet: what to install, and where MCP credentials go

To offer a private MCP (Model Context Protocol) server to a Claude Managed Agents (beta) agent as custom tools, your code talks to that server as an MCP client. The Anthropic SDK supplies client-side MCP helpers that convert the server's tools into runnable tools a worker accepts, but the helpers need an MCP SDK installed beside the Anthropic SDK.

If the server requires credentials, they are configured on the MCP transport, the object that carries requests to the server. Each language exposes a different hook.

| Language | Install | Credential hook |
| --- | --- | --- |
| Python | `pip install "anthropic[mcp]" "mcp>=1.24"` | `http_client` |
| TypeScript | `npm install @modelcontextprotocol/sdk` | `requestInit` |
| Go | `go get github.com/modelcontextprotocol/go-sdk` | `HTTPClient` |
| C# | `dotnet add package ModelContextProtocol` | `AdditionalHeaders` |
| Java | `com.anthropic:anthropic-java-mcp` | `.customizeRequest()` |
| PHP | `composer require mcp/sdk` | `headers` |
| Ruby | `bundle add mcp faraday event_stream_parser` | `headers` |
| Rust | `cargo add rmcp --features client,transport-streamable-http-client-reqwest` | `.custom_headers()` |

Ruby needs three gems rather than one, and Rust needs both listed features of `rmcp`.

Python has two details worth remembering. The install line pulls in two things, the Anthropic SDK's `mcp` extra and the MCP SDK at version 1.24 or later. That minimum exists because 1.24 renamed `streamablehttp_client` to `streamable_http_client`, so this import depends on it:

```python
from mcp.client.streamable_http import streamable_http_client
```

Also, calling `streamable_http_client(MCP_SERVER_URL)` with only the URL connects without any authentication. To send credentials from Python, configure an `http_client` and hand it to the transport.

A row in this table does not mean the language has a prebuilt worker. `EnvironmentWorker`, which serves the converted tools from a self-hosted sandbox, exists only for Python, TypeScript and Go.